# Design note: what to commit in a repository for the Claude plugin directory

These conventions keep a repository within the layout checks that the developer portal runs before the Claude plugin directory lists a plugin. "Plugin folder" means the folder containing `.claude-plugin/plugin.json`.

**Commit real content.** Anything the plugin loads is a regular file or folder. Symbolic links, Git submodules, and Git LFS pointer files block submission where the plugin loads them. In other locations they draw a warning, which doesn't prevent submitting.

**Treat Git LFS as two separate problems.** The pointer file falls under the rule above. The `filter` attribute, Git LFS included, falls under a stricter one: it must not appear in a `.gitattributes` file at the repository root, above the plugin folder, or inside it, and neither may other attributes that rewrite file contents. `export-ignore` and `export-subst` have a wider ban that covers every `.gitattributes` file. A violation doesn't become a finding in a report. Validation stops and shows **Couldn’t validate that repository**.

**Leave out operating system files.** `.DS_Store`, `Thumbs.db`, `desktop.ini`, and `__MACOSX` entries in the plugin folder block submission. The wording depends on when they are found. Validation gives a message that starts "This is a macOS or Windows system file", while the finding after submission is titled **Files in the repository the scanner won’t accept**.

**Pick names that work on both Windows and macOS.** File and folder names contain no colon, don't end in a dot or a space, and aren't Windows device names such as `con.md` or `prn`. No two names may differ by capitalization alone, so `Setup.md` and `setup.md` can't sit side by side. A bad name also stops validation with **Couldn’t validate that repository**.